An internet provider's developer wants to split one oversized ticket-sorting prompt into smaller stages but isn't sure what to build first. The flat list mixes outages, router swaps, late fees, plan upgrades and dozens more.

The pattern that fits on Claude Platform is a hierarchical classifier, built in two steps:

1. Organize the intents, meaning the ticket categories, in a taxonomic tree structure. Here, outages and router swaps could sit under a technical parent, and late fees under a billing parent.
2. Create a series of classifiers at every level of the tree, which makes cascading routing possible.

In the cascade, a ticket goes first to a Claude API call that chooses the parent, then to the classifier for that parent, which chooses a narrower intent. The approach suits 20 or more intent categories, where a single prompt can need an unwieldy number of examples.